A paint manufacturer asks Claude for evocative colour names, hundreds at a time. The developer writing the PHP job keeps hesitating over field names: underscores or capitals?

For the Message Batches API, the Claude PHP SDK uses camelCase. Four names cover the usual workflow: `maxTokens` inside a request's `params`, `processingStatus` on the batch, `stopReason` on a result's message, and `customID` on a result entry. The last one ends in a capital `ID`.

```php
$batch = $client->messages->batches->create(requests: [
    ['customID' => 'shade-1', 'params' => ['model' => 'claude-opus-5-6', 'maxTokens' => 1024, 'messages' => [...]]],
]);
// Poll retrieve($batch->id) until processingStatus === 'ended'.
foreach ($client->messages->batches->resultsStream($batch->id) as $entry) {
    if ($entry->result->type === 'succeeded') {
        echo $entry->customID, ': ', $entry->result->message->stopReason, "\n";
    }
}
```

One exception is allowed when writing a request: the ID key may also be `custom_id`. The spelling `customId` goes out unchanged and leaves the request without a `custom_id`.